`session.budget_reached` is a Claude Managed Agents webhook type that Anthropic sends when a session reaches its budget and pauses. It fires at most once for each budget value, so a session does not keep emitting new events of this type for the same limit. An endpoint receives it only if subscribed to the type, which is configured in the Console under Manage -> Webhooks. The value appears in the payload's `data.type` field.